Multi-step workflow agents are one of three agent types that Bluenote built using Claude for life sciences organizations. As Anthropic's case study describes them, they automate complex processes from start to finish. The work that they handle includes analyses, assessments, and document or form generation across multiple stages, and they do it with minimal supervision while maintaining strict regulatory compliance.